**Q: The Claude Console login email reached me fine, but the link gives an error. Should I just keep retrying?**

Start by taking note of the error message you see. This applies whether it's the login link or the verification code that fails. Next, visit the Claude status page and check for known service disruptions or maintenance activities. If the status page shows an ongoing system-wide incident, it's best to wait until service is restored before you troubleshoot any further. Also confirm that you're using the right flow for your setup: a link clicked on the device that requested it logs you in to the Claude Console automatically, while a code generated on another device has to be entered on the original one.